`/v1/messages` is the Claude API endpoint whose standard limits also govern the OpenAI SDK compatibility layer. That layer lets an official OpenAI SDK, configured with the base URL `https://api.anthropic.com/v1/`, make Chat Completions calls to Claude. The rate limits on those calls follow the standard ones that Anthropic defines for `/v1/messages`.